The site manager on a school renovation runs frequent Webex check-ins with electricians, plumbers and the architect. Booking the calls takes time, and afterward he struggles to recall who agreed to what. He wants help with setting up meetings, reading what was said, and getting a short account of each one.

Those three needs line up with what the Webex Meetings plugin for Claude advertises. According to its listing in the Claude marketplace, the plugin streamlines meeting management with "automated scheduling, transcript access, and recaps."

The listing's tool names correspond to these areas. On the scheduling side there are `webex-create-meeting`, `webex-update-meeting` and `webex-delete-meeting`. For transcripts the plugin has `webex-list-transcripts`, and for recaps it has `webex-get-meeting-summary`. He can add the plugin through the "Add to Claude" link at claude.com/marketplace/plugins/webex-meetings.